**`allowedWorkspaceFolders` in Code sessions**

`allowedWorkspaceFolders`, a Claude Desktop on 3P key, has two effects in Code sessions. As managed policy (Claude Code managed settings, which a separately deployed Claude Code policy can replace), it produces a filesystem sandbox for shell commands. Its roots are also passed as `additionalDirectories` at launch, and that part always applies regardless of managed-settings precedence. The filesystem sandbox doesn't run on every device, and even where it runs, hooks, local MCP servers, mods, and other processes run outside it.